Two teammates compared screens and were puzzled. On Lena's laptop, a background Claude Code session showed a small tally of finished work out of the total. On Arjun's, a similar row showed a short sentence instead.

Both were looking at agent view, the research-preview screen opened with `claude agents`, and the difference was their version. Claude Code v2.1.161 made row summaries show a `done/total` count for parallel work items. The same release made the peek panel, where you check on a session and reply, name the longest-running parallel work item. Later, v2.1.205 changed row summaries to show the session's own one-line report instead of the `done/total` count. Lena's tally therefore points to a version from v2.1.161 up to, but not including, v2.1.205, and Arjun's sentence to v2.1.205 or later.